# Decision Guide: Four Situations and Andy Fang's Responses

DoorDash co-founder Andy Fang discussed AI adoption with Boris Cherny, creator of Claude Code, in an Office Hours interview. This guide pairs situations he raised with the response he described. The responses reflect his experience at DoorDash.

**If a team asked to reimagine its work with AI is still bound by its ordinary job and processes:** expect it to give up pretty quickly, which is what Fang observed. He had better results from handing the team a token budget and asking it to tell cross-functional leadership what was hindering it beyond code generation.

**If a process can be streamlined or reimagined:** Fang pointed to designers working directly in prototypes and directly in the code.

**If a process exists for an important reason, such as compliance:** Fang recognized that such steps may need to go on. His suggestion was to put a question to the team: to shrink the timeline by 3x, how could agents automate a lot of the process or make it faster?

**If a team assumes every member must be a domain expert:** Fang said that is not necessarily required. DoorDash encourages fluid movement across the codebase and urges a lot of its mobile engineers toward full-stack work, which he said had become a lot more accessible than even a year earlier.

One matter remained open: how to spread these practices beyond the executive-sponsored teams that DoorDash had chartered to experiment. Fang said the company was still figuring out how to scale that. Ideally, in his telling, written artifacts from successful examples would be shared with various leaders so that adoption happens organically.